Ask one question of each dataset in a Compliance API integration: must it outlive its retention window or its deletion? If not, rely on direct API retrieval and avoid maintaining a parallel copy. A yes calls for export-and-archive. That covers audit or legal-hold horizons beyond 6 years (activity metadata, local session transcripts), eDiscovery that runs longer than the content policy, local transcripts needed past a finite custom period, chats or remote transcripts kept after deletion (a legal hold, for example), Claude Tag transcripts you have to keep, and content that a workflow may hard-delete.